**Operator instruction as the last message of a tool round**

An operator instruction is a `role: "system"` message that Claude treats as coming from you. In a Claude API tool loop, on a model that accepts system messages, it follows the assistant's tool call and the user message with the result:

```json
[
  {
    "role": "assistant",
    "content": [
      { "type": "thinking", "thinking": "", "signature": "..." },
      { "type": "tool_use", "id": "toolu_01", "name": "run_tests", "input": { "path": "tests/" } }
    ]
  },
  {
    "role": "user",
    "content": [
      { "type": "tool_result", "tool_use_id": "toolu_01", "content": "2 failed, 48 passed" }
    ]
  },
  { "role": "system", "content": "Plan mode is off. You can edit files." }
]
```

The empty-text thinking block goes back unchanged for preserved thinking. Breaking the placement rules for system messages gets a 400 error.